`cocounsel-legal:deep-research`, the Westlaw Deep Research skill in the CoCounsel Legal plugin, is for questions answerable from caselaw, statutes, regulations, administrative materials, secondary sources, Practical Law documents and Current Awareness materials, including JD Supra. It gives four examples: how courts have ruled on an issue or what authority supports or challenges a position; the elements or defenses of a claim, or the governing standard for an issue in a particular jurisdiction; how a statute, regulation, or doctrine is being interpreted and applied; and the arguments on both sides of an unsettled question.